**`Settings file not found` when opening Claude Code's agent view**

If Claude Code exits with a `Settings file not found` error as you open agent view, the settings path you gave doesn't point to an existing file. Correct the path or supply an inline JSON string, since either form is accepted. The flag involved is `--settings`, which overrides settings for agent view and its dispatched sessions, as in `claude agents --settings ./ci-settings.json --add-dir ../shared-lib`. To restrict both to particular named settings sources, the flag is `--setting-sources <sources>`. Agent view is a research preview feature.